Runners pay a small app to sign them up for road races. Each signup means reading the rules in one tab, completing the entry form in another, and checking the confirmation page. The developer's script clicks fixed screen positions and misses whenever an organizer shifts a button.

All of this happens inside webpages, which is what the browser use tool on Claude Platform is for: filling forms, reading page content and working across tabs.

```json
{
  "tools": [{ "type": "browser_toolset_20260801" }]
}
```

The app drives a browser under its own control and returns screenshots or page state. Claude works with clicks and typing, and also calls page-aware member tools such as `find`, `read_page`, `get_page_text` and `form_input`. That mix lets it act on references to page elements in addition to pixel coordinates.